**Q: If I make a colleague an Owner in our Claude for Government organization, does that also give her access to more models?**

Model access isn't what the role controls. Claude for Government keeps two separate settings for each member of an organization. The role decides what the member can manage. The seat tier decides which models the member can use and how much.

Making your colleague an Owner lets her reach the organization admin portal and manage the organization. To change which models she can use, or how much she can use them, change her seat tier. Both settings are on the Users page of the organization admin portal, where an owner can look up a user and change either the role or the seat tier.